**Hammering `retrieve` in a tight loop feels wrong. How would you space out the checks on a Claude batch in TypeScript?**

Put a 60-second pause between checks. The Message Batches API is asynchronous: most batches finish within 1 hour and the maximum is 24 hours, so a check every minute is a reasonable pace. With `client` as your `Anthropic` client from `@anthropic-ai/sdk` and `messageBatch` as the object returned by `client.messages.batches.create`, the loop is:

```typescript
let batch;
while (true) {
  batch = await client.messages.batches.retrieve(messageBatch.id);
  if (batch.processing_status === "ended") break;
  await new Promise((resolve) => setTimeout(resolve, 60_000));
}
```

The exit check comes before the sleep, so the loop stops as soon as a retrieval shows `"ended"`. Declaring `batch` outside the loop keeps the final state available afterward.